**Q: Why does my C# code stop compiling when I only change `client.Messages` to `client.Beta.Messages`? I left the request object exactly as it was.**

The request object has to change too. The Anthropic C# SDK organizes its types by namespace, and the client path you call decides which set applies. Calls under `client.Messages.*` take the non-beta types from `Anthropic.Models.Messages`. Calls under `client.Beta.Messages.*` take the beta types from `Anthropic.Models.Beta.Messages`. After your edit, the call sits on the beta path while the request is still built from the non-beta namespace.

```csharp
// for client.Messages.*
using Anthropic.Models.Messages;

// for client.Beta.Messages.*
using Anthropic.Models.Beta.Messages;
```

Switch the import along with the path, and rebuild the request from the beta-endpoint equivalents of the types you were using.